`client.beta.organization.workspaces.update` in the Anthropic Python SDK detaches a customer-owned bucket from a workspace in Enterprise Frontier Safeguards (EFS, in beta). This Admin API call enables `human_review` too, because Anthropic can refuse a detach that leaves Anthropic Human Review off.

```python
client = anthropic.Anthropic()

workspace = client.beta.organization.workspaces.update(
    "wrkspc_01AbCdEfGhJkLmNpQrStUvWx",
    inference_data_privacy={
        "safeguards_storage": {"type": "internal"},
        "human_review": {"type": "enabled"},
    },
    betas=["efs-2026-10-01"],
)

privacy = workspace.inference_data_privacy
if privacy and privacy.safeguards_storage:
    print(f"safeguards_storage: {privacy.safeguards_storage.type}")
```

The final lines read the resulting storage type from the returned workspace.